Usage credits let work continue past plan limits on a paid Claude plan. When they are enabled in Usage settings, reaching a five-hour session limit or any weekly limit does not stop the user. Requests switch to pay-as-you-go pricing charged to usage credits. They keep working until one of two things happens: the monthly spend limit is reached, or the usage credit balance runs out while auto-reload is off.